# Decision Guide: Which Zoom Meeting Request to Send

This guide draws on the rest-api skill of the Zoom plugin, a partner-built Claude plugin in anthropics/knowledge-work-plugins.

**Does the meeting exist yet?**

If it does not, create it. The skill's create call is `POST https://api.zoom.us/v2/users/me/meetings`, and its JSON body holds fields such as `topic`, `type` and a nested `settings` object. If the meeting already exists, send a PATCH to `https://api.zoom.us/v2/meetings/{meetingId}` instead.

**For a new meeting, when does it happen?**

The answer determines the number placed in `type`:

- It starts immediately, with no fixed time: use `1`, Instant.
- It takes place at a fixed date and time: use `2`, Scheduled.
- It recurs with no fixed time: use `3`, which the skill describes as PMI meetings.
- It recurs at a fixed time, as a series with a schedule: use `8`.

**Does an instant meeting need timing fields?**

The skill's instant example sends none. It sets `"type": 1`, leaves out `start_time` and `duration`, and otherwise includes only a `topic` and the settings `join_before_host`, `waiting_room` and `approval_type`.

**For an existing meeting, how much must be resent?**

Only the fields being changed, because PATCH supports partial updates. The skill demonstrates this with `updateMeeting(accessToken, meetingId, updates)`, its Node.js helper that sends the `updates` object as the PATCH body:

```javascript
// Only update topic
await updateMeeting(accessToken, meetingId, {
  topic: 'New Topic'
});

// Only update settings
await updateMeeting(accessToken, meetingId, {
  settings: {
    waiting_room: true,
    mute_upon_entry: true
  }
});
```